**Review checklist for hand-written changes to anthropic-sdk-rust**

A reviewer of Anthropic's Rust client library for the Claude API can check a change against these rules from the repository's CLAUDE.md.

**Edits to CLAUDE.md itself**
- The edit falls under the heading "This repository's own rules", where rules about hand-written code go. A generator writes the rest of the file, so a change elsewhere belongs in the generator.

**Files and formatting**
- A module with a folder is `foo/mod.rs`, with no `foo.rs` beside `foo/`.
- The change adds no `#[path]`.
- Each crate's imports are one `use` statement, matching rustfmt's `imports_granularity = "Crate"`.
- The inside of `json!` reads as JSON. It stays on one line if it fits, as in `{ "a": 1 }`, and otherwise has one key or item on each line.
- Every `allow(dead_code)` carries a reason that says when it can go.

**Stable and beta**
- Both share one generic type whose type parameter never has to be written.
- Anything that cannot be generic is written out twice, with a long beta copy in a `beta.rs` beside it.
- New code uses no macro for that duplication, and no `macro_rules!` where plain code will do, because users read it.

**Time and logging**
- Time comes from `crate::time`, which also works on wasm.
- Waits come from the client's `AsyncSleep`.
- Each log event names one of the targets in `src/lib.md`.
- A duration is a number in a field whose name ends in `_ms`.